One set of HTTP classes can serve both an application's code and `anthropic` Python SDK 1.x, even where that code still says `import httpx`. The SDK is built on `httpx2`, an API-compatible fork, and an application can arrange for the name `httpx` to give back that very module, so that `httpx.Client` and `httpx2.Client` are one object. The arrangement is for applications only and must be made in the entry point's opening lines, before `httpx` or `httpcore` loads, by calling `httpx2.alias_httpx()`.

```python
import httpx2

httpx2.alias_httpx()

import httpx

print(httpx.Client is httpx2.Client)  # True
```